**Checking how a hosted agent is configured for a turn**

Which model is the containerized research agent using, where did its API key come from, and which tools does it have? In the "Hosting your agent" cookbook, the first streamed event of every turn answers these through `model`, `apiKeySource` and `tools`. The same payload lists `mcp_servers`, `agents`, `skills`, `plugins` and `slash_commands`, along with `cwd`, `session_id`, `permissionMode`, `output_style` and `claude_code_version`. The Python Claude Agent SDK sends it as a SystemMessage whose subtype is `init`.